The business-pulse skill in Anthropic's small-business plugin ends a run with one line on what the pulse covered, then the most relevant next step and at most two others. If cash or accounts receivable (AR) flagged red, saying "who owes me money" runs `invoice-chase`. If growth questions dominate, "is my marketing working" runs `growth-pulse`. To make the pulse recurring, "Monday brief" runs `/monday-brief` every week. An offer the owner declined in that session is never repeated.